**Worked example: collecting scopes for a Zoom Phone provisioning tool**

Suppose a developer is building a tool that sets up desk phones and manages numbers through the Zoom Phone API. The developer looks up each endpoint in `granular-scopes.md`, the scope reference in the Zoom plugin of Anthropic's knowledge-work-plugins repository (sourced from Zoom's developer docs), and uses the `:admin` variant throughout. Each of these scopes also has a `:master` variant.

For device setup, the tool adds a device, reads its details, assigns an entity to it, and updates its provision template. It then syncs deskphones and reboots a desk phone.

```
phone:write:device:admin
phone:read:device:admin
phone:write:device_extension:admin
phone:update:device_provision_template:admin
phone:write:sync_device:admin
phone:write:reboot_device:admin
```

For numbers, it adds BYOC phone numbers, lists phone numbers, gets a single number, updates a number, and updates a site's unassigned numbers.

```
phone:write:byo_carrier_number:admin
phone:read:list_numbers:admin
phone:read:numbers:admin
phone:update:number:admin
phone:update:site_number:admin
```

The scope for getting one number uses the plural `numbers`, while the update scope uses the singular `number`.

Later the tool gains editing and cleanup features. It updates a device, unassigns an entity from the device, deletes the device, and deletes unassigned phone numbers.

```
phone:update:device:admin
phone:delete:device_extension:admin
phone:delete:device:admin
phone:delete:number:admin
```

The lines in each block follow the order of the operations described above it. Unassigning an entity and deleting a device are both delete actions, but they act on different resources, `device_extension` and `device`, so each has its own scope.